When a Claude Pro subscriber has run through the five-hour session limit or the weekly usage limits, one way to get them back to full is a limit reset. This works only if the subscriber holds a limit reset to use. Otherwise, weekly limits reset at the fixed time each week that is assigned to the account.